# Memo to the platform team: Claude Code identifiers from May 2026

Three changes in Claude Code 2.1.139 through 2.1.142 touch the settings and telemetry that a platform team manages centrally. The exact names are collected here.

**Scoping federated tokens.** Version 2.1.141 (May 13, 2026) added the environment variable `ANTHROPIC_WORKSPACE_ID` for workload identity federation. It applied when a federation rule covered more than one workspace, and it scoped the minted token to a specific one.

**Pinning the fast mode model.** With version 2.1.142 (May 14, 2026), fast mode used Opus 4.7 by default, replacing Opus 4.6. Setting `CLAUDE_CODE_OPUS_4_6_FAST_MODE_OVERRIDE=1` pinned fast mode to Opus 4.6.

**Telling subagent traffic apart.** Version 2.1.139 (May 11, 2026) labeled subagent activity in both API requests and OpenTelemetry (OTEL) spans:

| Where | Agent | Parent agent |
|---|---|---|
| Headers on API requests from subagents | `x-claude-code-agent-id` | `x-claude-code-parent-agent-id` |
| Attributes on `claude_code.llm_request` spans | `agent_id` | `parent_agent_id` |

The header names use hyphens and an `x-claude-code-` prefix, while the span attributes use underscores and no prefix. A dashboard query built on spans therefore needs the underscore names, and a filter on requests needs the hyphenated ones.

Engineers can confirm their installed release with `claude --version`. Of the three changes, the fast mode default arrived last, in 2.1.142.